**I sent five tags in one Claude Admin API request and got `invalid_tag_value`. How do I tell which tag is bad?**

The response won't tell you. In the project tags beta (beta header `ce-project-tags-2026-10-09`), errors with an `error_code`, such as `invalid_tag_value` or `unknown_tag_key`, don't name the tag that caused them. Send the tags one at a time and see which request fails.

Those single-tag requests are real changes, not tests. Each request that the Admin API accepts takes effect, so if four of your five tags are accepted and one is rejected, the project ends up with only those four. After correcting the bad tag, send it again to complete the set.